**Claude Desktop home** can be left with no choice made in Claude for Government, and release 2026.10.21.1 announced a change for one group of members in that state: those with **Chat in Claude Desktop** on and **Cowork in Claude Desktop** off. From November 9, 2026 (UTC), these members may be asked to relaunch Claude Desktop and then see the new home screen. They still do not get Cowork.